**`source` as routing metadata: product and app kind**

`source` in an Inference hooks frame (Claude Enterprise only) has two fields:

```json
"source": { "application": "claude-ai", "client": "web" }
```

`application` is the Claude product, commonly `claude-ai`, `claude-code`, or `cowork`. `client` is the kind of app: `"mobile"`, `"desktop"`, `"web"`, `"cli"`, or `"ide"`, or else `null` or absent. Both can depend on what the app reports about itself, unverified by Anthropic, so they are advisory and must not be the only basis for a security-critical decision.